Marketers and media teams who want to find and explore audience segments from inside Claude have a Dun & Bradstreet plugin built for that job. It is listed in the Claude marketplace under the name D&B Digital Audiences, and the line that introduces it there reads "Discover the Right Audiences Faster."